**Q: My chat UI needs a stop button. Can I cut Claude off from Python?**

Call `interrupt()` on a `ClaudeSDKClient`, the Python Agent SDK (`claude-agent-sdk`) class that maintains a conversation over several exchanges. The method takes no arguments, sends an interrupt signal, and returns `None`. It is async, so await it:

```python
await client.interrupt()
```

Here `client` is your connected `ClaudeSDKClient`. One condition applies: `interrupt()` works only in streaming mode, which is the mode in which the client's `query()` method sends requests. The SDK's standalone `query()` function does not support interrupts, so an app with a stop button should be built on `ClaudeSDKClient`.